**No repeat questions about settled fixes**

Once a plant user has answered a proposal for matching two spellings of a key, the question does not come back. Rejection means the records stay unmatched with no fresh proposal, and approval means the rule simply appears with the label **APPROVED**. If nothing at all awaits a yes, a single line states that, and the real next action takes the lead position. These instructions to Claude come from the approval gates of `data-consolidate`, the dataset-building skill in Claude for Manufacturing.